No on-device implementation is required for Claude to run code, fetch a web page or do a web search for a Swift app. Anthropic's infrastructure does that work inside one round trip. The beta Claude for Foundation Models package, which targets the Foundation Models framework in the OS 27 betas, turns these server tools on per model through the `serverTools:` argument. This example enables code execution plus web search with `maxUses` of 5:

```swift
ClaudeLanguageModel(name: .sonnet5, auth: auth, serverTools: [.webSearch(maxUses: 5), .codeExecution])
```